**Juro contracts for Claude: which tools does it expose?**

The Juro contracts listing in the Claude marketplace names seven tools for Juro's MCP server, the server that gives Claude users access to Juro's contract intelligence:

```
create-contract
download-document
fetch
graphql-search
request-upload-url
update-smartfields
upload-document-version
```

Alongside this list, Juro describes what users can do through the server without leaving Claude: search and analyse contracts, build reports, create contracts from approved templates, and edit and download documents.